**Claude Code managed settings in the Anthropic Python SDK**

An organization's Claude Code managed settings are reached in Python through the beta namespace `client.beta.organization.claude_code.managed_settings`. The namespace divides into three sub-resources, named `configuration`, `rbac_groups` and `rbac_group_default`, and every endpoint sits under /v1/organizations/claude_code/managed_settings/. RBAC stands for role-based access control.

The first sub-resource, `configuration`, is addressed without an ID. Its `retrieve()` method accepts no arguments and issues GET /v1/organizations/claude_code/managed_settings/configuration. Its `update(**params)` method issues POST to that same path. Either call yields a `BetaClaudeCodeManagedSettingsConfiguration`.

The second, `rbac_groups`, handles settings for a particular RBAC group, which is identified by `rbac_group_id`. Reading is done with `retrieve(rbac_group_id)`, a GET on /v1/organizations/claude_code/managed_settings/rbac_groups/{rbac_group_id}. Writing is a POST on the same path, and here the naming departs from the other two sub-resources: the method is `set(rbac_group_id, **params)`, not `create` or `update`. Both `retrieve` and `set` produce a `BetaClaudeCodeRBACGroupManagedSettings`.

The third, `rbac_group_default`, holds the RBAC group default. Despite the word "group" in its name, neither of its methods takes a group ID. `retrieve()` maps to GET /v1/organizations/claude_code/managed_settings/rbac_group_default, `update(**params)` maps to POST on that path, and both return `BetaClaudeCodeRBACGroupDefaultManagedSettings`.

```python
settings = client.beta.organization.claude_code.managed_settings

configuration = settings.configuration.retrieve()
group_default = settings.rbac_group_default.retrieve()
one_group = settings.rbac_groups.retrieve(rbac_group_id)
```

Of these three reads, only the last needs an argument.